**Rule for top-level effort in cached conversations**

Top-level effort, meaning the `output_config.effort` value on a Claude Messages API request, should stay the same from one request to the next within a cached conversation. Altering it can invalidate all or part of the prompt cache. Some models offer per-message effort, a `system` message in `messages` that changes the level and keeps the cache. Where the model lacks it and a long session relies on prompt caching, select a level at the outset and leave it unchanged.